An edit to the YAML settings file that seems to have no effect may be losing to an environment variable. Self-hosted Claude Managed Agents ranks variables first, the file second, and defaults last. The startup log settles the question: it lists the settings you set and most defaults with their origin, such as `(file)` in `server.addr=0.0.0.0:8400 (file)`, and it masks secrets with `***`. Overriding file settings with variables is risky on the Compose stack. Unless the documentation calls for it, avoid it, since `docker compose up` can fail and the server can stay down when the file relies on that setting.